**I work at a nonprofit and I'm new to all this. I assumed GovTribe in Claude only handles contracts, so it wouldn't help with grants. Am I wrong?**

You are. GovTribe, the Claude marketplace integration for searching government procurement and spending data, lists four tools for federal grants. `Search_Federal_Grant_Opportunities` searches grant opportunities, and `Search_Federal_Grant_Awards` searches grant awards. `Search_Federal_Grant_Sub_Awards` covers sub-awards, while `Search_Federal_Grant_Programs` covers grant programs. All four have "Federal" in their names. The four state and local tools in the same listing are all contract tools, so the grant searches that GovTribe lists for Claude are federal ones.